Claude Managed Agents is a suite of APIs from Anthropic for building and deploying agents at scale. A developer works with it in three steps. First, they define an agent, which is a definition with specific tools, a persona and capabilities. Next, they configure an environment, a sandbox with the right packages and network controls. Finally, they start sessions, the individual runs in which Claude does the work, from their own application.